**Got sample wording for prodding the model to consult the advisor? Mine just says "use the advisor."**

Anthropic's Python example for the advisor tool (beta, Claude Messages API) uses this reminder for the executor, the model that carries out the task and may consult a stronger advisor model:

```python
NUDGE_TEXT = (
    "You have not consulted the advisor yet. If the task has a non-obvious "
    "design decision or a failure mode you haven't ruled out, call advisor "
    "now before committing to an approach."
)
messages.append({"role": "user", "content": NUDGE_TEXT})
```

The text notes that no call has happened, gives two conditions that justify one, and asks for it before an approach is chosen. Send it only when no advisor call has occurred. Omit it for Opus executors and for system prompts that already urge restraint about the advisor.